**Self-test: predict what a Claude API streaming request does**

Each exercise changes the `thinking` line of this TypeScript SDK program. Predict the outcome before reading the answer.

```typescript
const stream = client.messages.stream({
  model: "claude-opus-5-6",
  max_tokens: 64000,
  thinking: { type: "adaptive" },
  messages: [{ role: "user", content: "Plan a three-day hiking route" }],
});

for await (const event of stream) {
  if (event.type === "content_block_start") {
    if (event.content_block.type === "thinking") console.log("\n[Thinking...]");
    if (event.content_block.type === "text") console.log("\n[Response:]");
  }
}
```

**Exercise 1. What triggers each label?**
A `content_block_start` event announces a new block, and `event.content_block.type` reports its kind. A `"thinking"` block prints the first label and a `"text"` block prints the second.

**Exercise 2. The program is extended to write `event.delta.thinking` for each `"thinking_delta"`. Does reasoning text appear?**
It does not. On Claude Opus 5.6 the `display` option defaults to omitted, which leaves thinking text empty. The same default holds for all of Opus 4.7 and later, Sonnet 5 and later, Fable 5/5.1/5.2 and Mythos 5/5.1/5.2. The fix is `thinking: { type: "adaptive", display: "summarized" }`.

**Exercise 3. The line becomes `thinking: { type: "disabled" }`.**
The API answers with a 400 error, because adaptive is the only thinking setting that Claude Opus 5.6 accepts.

**Exercise 4. The line becomes `thinking: {type: "enabled", budget_tokens: N}` and the model changes to Claude Sonnet 5.6 or Claude Opus 5.5.**
The result is again a 400. Both models refuse `budget_tokens` and `disabled`, just as Claude Opus 5.6 does.